An operations analyst set up a filter combination in the TRES Finance dashboard and stored it. Now he wants a colleague to open that same view without rebuilding it by hand.

The tres-ledger-link skill, part of the TRES Finance plugin for Claude Code, documents a parameter for this. `savedFilters` takes one saved-filter ID, and the skill's example is:

```
https://<subdomain>.tres.finance/ledger?savedFilters=12345
```

It is one of three single-value parameters that the skill groups together for the ledger's Transactions tab. The other two are `description` and `globalSearch`, and each takes a single string. Unlike multi-select filters such as `platforms`, which hold comma-joined lists, these three carry one value apiece. Every value is URL-encoded, so a space in a `description` or `globalSearch` string is written as `%20`.